MIN_ROUNDS, default 4, is a setting of `/math-proof:siege` in the math-proof plugin for Claude Code. From round MIN_ROUNDS on, the judge sub-agent may conclude freely. Before that round it may conclude only when the ledger, the run's record of proved, refuted and open claims, holds an audited chain. Whether that condition is met is decided by the bookkeeping script, scripts/ledger.py.